**Q: I'm new to MCP. Can my server simply tell the agent "use this skill" without depending on the host to discover it first?**

Yes, through the server's `instructions` field. SEP-2640 (Skills Extension, created 2026-04-23) says that an MCP server MAY direct the agent to specific skill URIs, such as `skill://pdf-processing/SKILL.md`, from that field.

The host needs no discovery machinery for this to work. The URI is simply present in the model's context, and it is readable with the standard `resources/read` method. The pointer is optional for servers. Keep one limit in mind: reading a `SKILL.md` with `resources/read` returns its content but does not by itself activate the skill, because activation happens only through the host's own skill-loading path.